**Q: I want to look back at how my agent's project notes evolved over six months. Can I rely on the memory store to keep all of that?**

Not for that long. Claude Managed Agents memory stores (beta) save an immutable memory version for each change, but past versions might be deleted once 30 days have passed. For a longer record, export versions through the API while they are retained. In the Python SDK, list them and then retrieve each one, since retrieval adds the full `content` body:

```python
versions = client.beta.memory_stores.memory_versions.list(
    store.id,
    memory_id=mem.id,
)
for v in versions:
    version = client.beta.memory_stores.memory_versions.retrieve(
        v.id,
        memory_store_id=store.id,
    )
    print(version.content)
```

Replace the `print` with a write to your own storage.